To watch a Claude Managed Agents session in a browser, take the session's id and append it to a Console path on `platform.claude.com`. In Python the id is available as `session.id` after the beta call `client.beta.sessions.create`, and the example shown in the Claude Cookbook's MongoDB Atlas fraud-review recipe carries the prefix `sesn_`. The address pattern is `https://platform.claude.com/workspaces/default/sessions/{session.id}`, which for the cookbook's run came out as:

```
https://platform.claude.com/workspaces/default/sessions/sesn_01LbAUC1V36CQS3Sk26eixTc
```